**"3P update" in the internal-comms skill: Progress, Plans, Problems, correct?**

Correct. In the internal-comms skill from Anthropic's GitHub repository anthropics/skills, a 3P update is a team update that covers Progress, Plans and Problems, and those three words are the three Ps. The internal-comms skill is a set of resources for writing internal communications in the formats that a user's company likes to use, and 3P updates are one of the types it lists, alongside company newsletters, status reports and others. The skill keeps a dedicated guideline file for this type, `examples/3p-updates.md`, which it labels "For Progress/Plans/Problems team updates."